**Why the projected AKS token goes to Entra first**

The file at `AZURE_FEDERATED_TOKEN_FILE` in an Azure Kubernetes Service (AKS) pod holds a token projected by Kubernetes and signed by the cluster's OIDC issuer, so it is not Entra-issued. On the Entra-mediated path to the Claude API, Anthropic's `POST /v1/oauth/token` receives a Microsoft Entra access token. The pod gets one by submitting the projected token to Entra's token endpoint as the assertion in a federated `client_credentials` grant, and only then goes to Anthropic. This sequence is the two-hop exchange of Entra Workload Identity.